So that counsel does not have to teach the local rule to the tool, the state's own wording of a claim's elements is offered unprompted next to the baseline, and the choice between them stays with the user. The trigger is a mention of California, Delaware or New York, described as the three most common commercial fora, in either the active matter's `matter.md` or the practice profile's `## Company profile → Core jurisdictions`. This instruction to Claude governs civil element charts in `/claim-chart`, a skill in Anthropic's claude-for-legal repository.